**How do I add Claude Marketplace to Claude Code? I assumed `/plugin marketplace add` would take claude.com/marketplace.**

It isn't something you add that way, because two different things share a similar name. Claude Marketplace is the website at claude.com/marketplace, where you browse plugins, connectors, partner products, and service partners.

A Claude Code plugin marketplace is something else: a repository or directory with a `.claude-plugin/marketplace.json` file that lists plugins and where to fetch them. That kind of catalog is what `/plugin marketplace add` is for. Use the website for browsing, and note that claude.com/marketplace/plugins shows what Anthropic's official plugin marketplace lists.